**Q: Before I show my team the Summary chart in the claude-api skill's full eval report, what should I look for? One axis label is `6.838607594936709`, which seems off.**

That tick means a formatter is missing. The y-axis ticks on the Summary chart should be short, readable numbers, so fix it and rebuild `report.html` before sharing.

The second thing to inspect is direction. Latency, cost and error rate are lower-is-better metrics, and they must read that way. If the chart or its colour scale implies that higher is better for one of them, your team's first impression will be backwards: a slower or more expensive variant would look like the improvement. Both checks apply to the full viewer produced by `build-report.mjs`.